A marketing analyst has added the customer segmentation example server to `claude_desktop_config.json`, restarted Claude Desktop, and is now looking for a button that opens the scatter charts. The step she is missing is a prompt.

The customer segmentation server is an example MCP App, which is interactive UI that an MCP server renders inside a Claude conversation. Once an example server is connected in Claude Desktop, the user asks Claude to use it. With this server connected, she can ask Claude to show her recent customer data, and the MCP App renders inline in the conversation. Claude may first ask for permission to display the app. If the tool runs but no app appears, the Troubleshoot MCP Apps page lists what to check.